**Q: My understanding is that once an MCP request becomes a task, the normal response goes away and polling replaces it. Is that what SEP-1686 proposed?**

That isn't how SEP-1686 (Tasks, created 2025-10-20) framed it. The proposal treats tasks as metadata that augments an existing request, not as a separate execution model that replaces it. The original request/response flow stays intact, and the request still gets a response eventually. What a task adds is a second route to the outcome: a polling-based mechanism for retrieving the result, using `tasks/get` and `tasks/result`.

This describes the design as accepted. SEP-1686 is kept as a historical record of the experimental tasks feature shipped in the `2025-11-25` Model Context Protocol specification, and the draft specification moves tasks out of the core protocol into the `io.modelcontextprotocol/tasks` extension (SEP-2663).